A redirect from a connector's own server kept working in Claude Code after version 2.1.299, released October 14, 2026, but several others did not. When claude.ai's connector proxy or an Anthropic-hosted MCP server answers with an HTTP redirect, Claude Code no longer follows it. The same refusal applies in cloud and self-hosted runner sessions to a redirect sent by the session's MCP proxy.